**Which stop reasons mean "keep going"?**

*I'm recording turns from a streaming Python tool runner on the Claude API. My plan was to list the stop reasons that end things and continue on everything else. Sound right?*

Invert that check. Exactly two values mean that the turn continues: `tool_use` and `pause_turn`. Any other `stop_reason` means stopping right there. Order matters as well: append the assistant turn to your mirrored history first, and inspect its stop reason second.

```python
for stream in runner:
    message = stream.get_final_message()
    history.append({"role": "assistant", "content": message.content})
    if message.stop_reason not in ("tool_use", "pause_turn"):
        break
    result = runner.generate_tool_call_response()
    if result is not None:
        history.append(result)
```

The `break` keeps `generate_tool_call_response()`, which executes the tools, from running on a finished turn. Here `runner` comes from the beta `client.beta.messages.tool_runner(..., stream=True)`.